The 75% mark changes how often an LLM gateway hears from Claude Desktop following Claude's replies. While a user is below 75% on their limits, the app checks usage no more than once every five minutes. Once the user has reached 75% of any limit, the cap becomes one check per minute. Each check is a `GET /api/oauth/usage` request to the gateway, which reports that user's limits.